**Naming sessions after the ticket automatically**

Freelancer Dmitri juggles four client projects and renames each Claude Code session by hand so he can tell them apart later. He often forgets.

He can let a SessionStart hook do it. This hook runs when a session starts or resumes, and its `sessionTitle` output field sets the session title:

```json
{
  "hookSpecificOutput": {
    "hookEventName": "SessionStart",
    "sessionTitle": "bakery-checkout-fix"
  }
}
```

Whether the title applies depends on `source`, an input field that tells the hook how the session began. It applies when `source` is `"startup"`, `"resume"`, or `"fork"`. The other two values, `"clear"` and `"compact"`, are not in that list.

Because the hook also fires on resume, Dmitri's script can read the `session_title` input field first and avoid overwriting a custom title. A plugin that supplies `sessionTitle` must be installed before the session starts.